Organizing test cases, runs and plans from Claude is the job of twelve tools in one marketplace plugin. Five list existing items (`listTestCases`, `listTestIds`, `listTestCaseTemplates`, `listFolders`, `listSubTestPlans`), two get plans (`getSubTestPlan`, `getTestPlan`), four create things (`createTestRun`, `createTestCase`, `createProjectOrFolder`, `createLCASteps`), and `addTestResult` adds a result. The plugin that provides them is BrowserStack.